**A type checker that rejects `"auto"`**

Kenji is porting an agent from TypeScript to Python. The original uses the permission mode `"auto"`, but his type checker flags that value in the Python code, and he has silenced the complaint with an ignore comment. His pinned release of the Claude Agent SDK for Python predates the value.

Version 0.1.57 added `"auto"` to the `PermissionMode` type, which lists the accepted permission modes. The change brought parity with the TypeScript SDK and with CLI v2.1.90+. Kenji upgrades the SDK to 0.1.57 or later, confirms his CLI is v2.1.90 or newer, and deletes the ignore comment.

In auto mode, tool calls that need the safety check are refused when the CLI cannot reach it. Version 0.2.194 added `ask_when_auto_mode_cannot_check`, off by default, which sends those calls to `can_use_tool` instead.